**Claude Code at Travelers**

Claude Code, according to Anthropic's case study "Deepening risk expertise through AI," advances modern engineering practices at Travelers. The practices listed include code generation and analysis, documentation, and testing. Anthropic presents this use of Claude Code within its description of how Travelers is integrating AI throughout the software development lifecycle.